**Work item fails and an empty folder sits under `/mnt/memory`**

Someone ran `mkdir /mnt/memory/user-preferences` to be helpful, and now the self-hosted worker for Claude Managed Agents (beta) fails the work item for a session that attaches that memory store. Being empty does not make the folder acceptable, because anything already present at the location triggers the failure. The worker expects to make the directory itself upon claiming the session and to delete it once done. The location in question is the store's `mount_path`, written `mountPath` in Java and PHP and `MountPath` in C# and Go.